**Q: What overall structure should a Zoom Contact Center integration follow, start to finish?**

The Contact Center Integration guide in the partner-built Zoom plugin for Claude gives a core architecture in five steps:

1. Initialize context and identity.
2. Start the channel service.
3. Handle engagement events and context switches.
4. Persist engagement-scoped workflow state.
5. End and clean up channel services.

The channel service in step two is chat, video, ZVA, or scheduled callback. Steps three and four both center on the engagement: the integration handles its events and stores workflow state scoped to it. The sequence finishes with cleanup, so the channel services are ended as part of the architecture.